`APIStatusError`, the Anthropic Ruby SDK's exception for an error answer from the service, is raised only once the retry policy is done. Responses with status 408, 409, 429 or 5xx, or whatever the `x-should-retry` header says, are retried first. An `error` event inside an otherwise successful stream goes through the same `APIStatusError.for` factory, built off the response that is already open. In that case the exception's `type`, the parsed error type, says more than its `status`.